A reconciliation test keeps failing at a ticketing startup. It compares outcomes of employees' tool requests from two Claude Enterprise data sources and flags every refusal as a mismatch.

The two sources use different words. The Connectors API (beta for Claude Enterprise, header `anthropic-beta: ce-connectors-2026-09-16`, unavailable with HIPAA readiness enabled) gives a request's status as `pending`, `approved` or `denied`. The Activity Feed records a denial as `admin_connector_request_resolved` with `decision` set to `dismissed`, whether an Enterprise Admin API key or an owner denied it. A key's approval has `decision` set to `approved`. The `resolved_count` field is the number of waiting members that the decision answered.

The test should pair `dismissed` with `denied`, with one caution: setting a block, which bars a connector from requests, also records `dismissed`. Reading the feed needs `read:compliance_activities` or `read:org_audit`.